Anthropic's webinar "Claude Code for Data Engineering" gives a reason for handing much of a data team's reactive work to Claude: doing so frees engineers "for the higher-level architecture that prevents these issues in the first place." The issues in question are fire drills such as a broken pipeline, stale data or an unexplained change in a KPI (key performance indicator). Anthropic's data engineering team is the team described as working this way.